A shell command refused because its program is not on the allowlist and a file edit refused because its path leaves the project root are reported to Claude in the same way. The application returns the error text with a flag marking the call as failed, so that Claude can recover. One shape covers both the bash tool and the text editor tool of the Claude API: `{"type": "tool_result", "tool_use_id": "...", "content": "<error text>", "is_error": true}`, a `tool_result` block with `is_error` set.